A cost calculator that hard-codes 10% of the base input price for cached tokens would overstate the bill on eight Claude models. The correct share is 2.5% for Claude Fable 5.1, Claude Fable 5.2, Claude Mythos 5.1 and Claude Mythos 5.2, and 5% for Claude Sonnet 5.5, Claude Sonnet 5.6, Claude Opus 5.5 and Claude Opus 5.6. The 10% figure is only the default for prompt caching reads.